**Q: I heard that turning on computer use makes the Claude API write its own system prompt. Does mine get thrown away?**

No, yours is kept. Including the computer use tool in a request does make the API generate a system prompt specific to computer use. It resembles the regular tool use system prompt but opens with this text:

> You have access to a set of functions you can use to answer the user’s question. This includes access to a sandboxed computing environment. You do NOT currently have the ability to inspect files or interact with external resources, except by invoking the below functions.

Whatever you pass in the `system` parameter is still respected, just as with regular tool use, and the API uses it when constructing the combined system prompt.